# How to count tokens per step in the TypeScript Agent SDK

A `query()` call in the Claude Agent SDK for TypeScript can run through several steps. Each step is one request/response cycle: Claude replies, perhaps calls tools, reads their results and replies again in the next step. To see how many tokens each step used, read the assistant messages.

**1. Find the fields.** An assistant message wraps a `BetaMessage` at `message.message`. The ID is therefore `message.message.id`, and the counts are in `message.message.usage`, under `input_tokens` and `output_tokens`.

**2. Count each ID once.** If Claude uses several tools in one turn, that turn arrives as several assistant messages with an identical ID and identical usage. Adding them all inflates the total, so remember the IDs you have seen.

```typescript
const seenIds = new Set<string>();
let inputTokens = 0;
let outputTokens = 0;

// Call this with every assistant message from the query() stream.
function recordStep(message: any) {
  const { id, usage } = message.message;
  if (seenIds.has(id)) return;
  seenIds.add(id);
  inputTokens += usage.input_tokens;
  outputTokens += usage.output_tokens;
}
```

With four messages sharing one ID in the first step and one message with a new ID in the second, `recordStep` adds usage twice, not five times.

**3. Skip all of this if you only want the total.** The agent loop finishes with a result message of type `SDKResultMessage` (the Python SDK calls it `ResultMessage`), and it includes `total_cost_usd`. Keep the last nonzero value:

```typescript
let estimatedCost = 0;

// Call this with every result message.
function recordResult(result: any) {
  if (result.total_cost_usd) estimatedCost = result.total_cost_usd;
}
```

`estimatedCost` is a client-side estimate, suitable for rough budgeting but not for billing.